**If I ask a model for something it can't do in a Managed Agents `model` object, does the platform quietly fall back? Writing error handling now.**

In two cases, Claude Managed Agents rejects the request with a 400 error instead of falling back:

1. A per-session `model` override sets an `effort` level that the model doesn't support. The named levels are `low`, `medium`, `high`, `xhigh` and `max`, and a given model may not accept them all.
2. `inference_geo`, the setting that pins the geography serving model requests, is set on a model that doesn't support geographic inference pinning.

Defaults come into play when a field is omitted. An override with no `effort` runs at that model's default effort level, and one with no `inference_geo` leaves the session unpinned.